Work can pass between two Claude models by escalation or by delegation. With escalation, the thing handed over is a hard decision, and the model that receives it acts as an advisor to the executor that raised it. With delegation, the thing handed over is bulk work, which goes from an orchestrator to lower-cost workers. These two handoffs define the common multimodel patterns on Claude Platform, where a frontier model is teamed with a cheaper one: the executor-advisor pattern and the orchestrator-worker pattern.